**I write trading strategies in Python and came across a Thuztra plugin in the Claude marketplace. What would it actually let Claude Code do?**

According to its listing in the Claude marketplace, the Thuztra plugin teaches Claude Code how to work with the Thuztra desktop app. The listing names four things that Claude Code learns from it: to check data, to scan for look-ahead, to backtest Python strategies through Thuztra, and to read the curve-fit verdict that Thuztra gives and treat it honestly. The backtests go through Thuztra, and the curve-fit verdict is Thuztra's own, which Claude Code is taught to read. The plugin is a skill only, so this workflow depends on having the Thuztra app, which is available for Mac, Windows or Linux.